**Q: So the worksheets from Anthropic's `k12-lesson-differentiation` skill are labeled with letters rather than "below grade level" and so on, right?**

Right. Student documents name the tiers Group A (below), Group B (at) and Group C (above). The document's `title` carries the group letter according to the subject template, and the `eyebrow` keeps its standard form with no level wording:

```
"[Grade] [Subject] · [standard_code]"
```

The skill treats grade-level labels as teacher words. The link between letter and level is therefore carried by the tier labels in the teacher plan, such as "Below (Group A)", and not by the pages students receive.